**The 10% threshold for MCP tool descriptions in Claude Code**

Users with many MCP tools configured spend context on those tools' descriptions. To reduce that usage, Claude Code 2.1.7 stopped loading the descriptions upfront once they passed 10% of the context window, deferring them and having them discovered via the MCPSearch tool. Opting out is possible by listing `MCPSearch` under `disallowedTools` in settings. The behavior, turned on by default for everyone in that release, is called MCP tool search auto mode.